Relationship Signals is the second numbered part of the `/pre-meeting` prep document in Anthropic's Claude for Financial Advisors plugin. According to the Miller demo, the plugin's fictional sample client document, on a real client it is "sourced from meeting notes (Zocks) and CRM notes fields, each signal cited." The sample shows citations in forms such as "(per meeting notes, 6/11)" and "(per CRM notes)" after each signal.